When nothing is uncommitted, the example `code-quality` plugin for Claude Code skips validation and reports `{"systemMessage": "No changes to validate. Task complete."}` with exit code 0. That early exit depends on empty output from `git status -s`:

```bash
if [[ -z $(git status -s) ]]; then
  echo '{"systemMessage": "No changes to validate. Task complete."}'
  exit 0
fi
```

This is the first check, placed right after `set -e`, in the plugin's bash hook script. Anthropic's plugin-dev plugin shows that script in its plugin-structure skill under the name `hooks/scripts/validate-commit.sh`.